**Foreground or background when no one is chatting**

Whether a headless `/claude-api hillclimb` eval of a Claude-powered app can go in the background depends on how long the session lives. If it remains open, as an SDK session can, the background `Bash` launch used interactively applies unchanged. If the session finishes after a single run, anything still in the background is stopped at that moment, so the eval needs the foreground. That second case is the one-shot `-p` run.